# Decision guide: diagnosing Zoom API rate-limit surprises

The partner-built Zoom plugin in Anthropic's knowledge-work-plugins repository lists five common gotchas in the rate-limiting guide of its rest-api skill. Each symptom below is matched to the guide's explanation or fix. A 429 is the HTTP status Too Many Requests.

**Did the 429 arrive on the first request of the day?** Another app on the account has used the quota. Zoom's rate limits are per account, so all apps on it draw from the same allowance.

**Do the limits differ from the documented figures?** The account type needs checking, because Free, Pro and Business+ plans have different limits.

**Did a daily limit arrive unexpectedly?** Zoom sorts endpoints into Light, Medium, Heavy and Resource-Intensive categories, and the last two share a daily quota. For the main REST API the guide gives the combined figure as 30,000 per day on Pro and 60,000 per day on Business+.

**Are DELETE requests failing when they run together?** Only one concurrent DELETE on the same user is allowed. The fix is to serialize those operations so that they run one after another.

**Does meeting creation stop at 100 in a day?** That is the per-user limit on meeting creates and updates, which is separate from the account-level limits. The remedy is to distribute creation across hosts. The guide's example rotates through a list of host users with `hosts[hostIndex % hosts.length]`, sends each meeting to `POST /users/${host}/meetings`, and sleeps 100 ms between requests to prevent a per-second burst.